Can a Claude request that uses an output format pause in the middle of its text? It cannot: the one place it can pause is directly after a server tool call or result. A strict tool puts a request under the same rule, as does choosing a model that can't continue an incomplete block, and some requests that set `stop_sequences` fall under it too. This pause restriction belongs to Resumable Messages, a beta feature of the Claude API.